**Steps after `session.error` for a web setting that is no longer valid**

`session.error`, when emitted because a previously accepted `web_search` or `web_fetch` setting failed at tool initialization, leaves a Claude Managed Agents (beta) session in `idle` with no retry. Three actions continue the work:

1. Update the session's tools to fix the setting.
2. Update the agent too, so that new sessions begin with the corrected configuration.
3. Send a new `user.message`.